Contribution metrics, the public beta feature of Claude Code analytics that connects a Team or Enterprise organization's GitHub account, begin populating automatically once setup is complete. The data does not necessarily show up right away: allow up to 24 hours for it to appear. At present the dashboard processes the data once daily.